A graduate student opens the **Code** tab in Claude Desktop to clean up her analysis scripts, sends a prompt, and gets `Error 403: Forbidden`. Sending the prompt again brings the same refusal.

This is an authentication failure, and the fix that works most often for it is signing out from the app menu and then signing back in. The same first step applies to other authentication errors in the Code tab.

If the error remains, she has two more things to look at. One is her plan: the Code tab check is for an active paid subscription, which means Pro, Max, Ultra, Team, or Enterprise. The other is her network, so she checks her internet connection and her proxy settings.